**Change request: installing the self-hosted Claude Managed Agents server on GKE**

**Change.** Install the `cma-server` Helm chart of self-hosted Claude Managed Agents on a Google Kubernetes Engine (GKE) cluster.

**Source of the software.** The chart comes from the release archive. Access to that download is requested from the Anthropic account team. Members of a Claude Console organization that already has access sign in and switch to it. The operator extracts the archive and issues all commands from its top directory, on a machine that has `helm`, `kubectl`, `docker buildx`, `openssl`, and the `ant` CLI.

**Cluster conditions to confirm.**
- The Kubernetes version is 1.30 or later.
- The Agent Sandbox controller is present, through the Agent Sandbox add-on.
- Nodes run gVisor, through a GKE Sandbox node pool.
- The network plugin enforces NetworkPolicy, which means Dataplane V2 or Calico.

If the change moves to another kind of cluster, the steps hold, but these prerequisites and a few chart values differ.

**Privileges.** The operator needs cluster-admin rights or the equivalent, since namespaces, Roles, and a ClusterRoleBinding are created. The namespaces `cma-server` and `cma` are made beforehand with `kubectl create namespace`, and each is labeled `pod-security.kubernetes.io/enforce=restricted pod-security.kubernetes.io/enforce-version=latest`.

**Execution.** With the images pushed, the database and Secrets created, and the values file `cma-server-values.yaml` saved, run:

```bash
helm install cma-server kubernetes/server/chart --namespace cma-server -f cma-server-values.yaml --wait
```

**Expected result.** An environment named `default` exists, and its key is stored in the namespace `cma`, in the Secret `cma-environment`. To check, run:

```bash
kubectl -n cma-server logs job/cma-server-environment-default
```

One line should appear, starting with `filled Secret cma/cma-environment`.

**If the first install fails.** Run `helm uninstall` for the `cma-server` release, and only then run `helm install` again.